**`prefix_mismatch_behavior` turns observation into an enforcement test**

`block_binding.prefix_mismatch_behavior` is the one documented name for the Claude API field (beta `thinking-binding-controls-2026-08-01`) that sets what happens when a replayed `thinking` block fails the prefix check, the test that the conversation before the block is unchanged. A test of what enforcement costs has to set it, inside `thinking`:

```json
"block_binding": {"prefix_mismatch_behavior": "drop_block"}
```

With the beta header alone, a request that gets no error loses no blocks; failures are merely recorded as `thinking_mismatch_allowed`, which helps locate edits in production.